**The agent asked for tool approval while my Java app was offline. Now that I'm back on the Claude Managed Agents session, do I still owe it a decision?**

You do if the call is unresolved. A tool call whose evaluated permission is `ask` pauses for your decision. When the listed history contains such a call with no confirmation and no result, it is still waiting, and the reconnecting client answers it just as in the normal streaming loop:

```java
client.beta().sessions().events().send(session.id(), EventSendParams.builder()
    .addEvent(BetaManagedAgentsUserToolConfirmationEventParams.builder()
        .toolUseId(toolUseId)
        .result(BetaManagedAgentsUserToolConfirmationEventParams.Result.ALLOW)
        .build())
    .build());
```

`toolUseId` is the paused call's id, and `Result.DENY` refuses the call. Ask a person or apply your own rule, and deny when unattended. So while reading history from `list(session.id()).autoPager()`, look for unanswered `ask` calls as well as collecting ids for deduplication.